**The cron trigger succeeded and I have the run record. Is there a special API for watching what the agent does next?**

There's no special API, because the session is an ordinary one. In Claude Managed Agents (beta), each firing of a scheduled deployment writes a deployment run record (`drun_` prefix), and a successful record includes the `session_id` of the session it created. Take that ID and follow the session the way you would follow any other: through its event stream or through webhooks. In Python, the ID is an attribute of the run:

```python
run = client.beta.deployment_runs.retrieve(run_id)
print(run.session_id)
```

If the attempt failed, `session_id` is null and the run's `error` explains why no session was created.